A platform engineer's company runs Claude Code through Amazon Bedrock. In November she read about an experimental feature that trims tool output, saw only subscription and Console accounts mentioned, and set it aside. She now wonders whether anything has changed.

It has. The feature is Code Mode, in which Claude writes JavaScript that calls tools and reads back only what it needs. In a December 10 update to its November 12, 2026 changelog entry, Anthropic announced that Code Mode also works through cloud providers such as Amazon Bedrock, Google Cloud's Agent Platform, and Microsoft Foundry.

The version matters. Cloud provider support needs Claude Code version 2.1.331 or later, which is higher than the 2.1.323 given in the original entry. The engineer should confirm her version and review the Code Mode requirements, where Anthropic gives more details.